**`grant_source`**

`grant_source` is an optional field on the Compliance API activity `ccr_agent_proxy_anthropic_oidc_token_minted`. It says what allowed the Claude Code session to use the credential's agent proxy profile for this mint. "profile_binding" means a binding of the profile covers the session, such as one to its organization or agent, and it is reported even when a rule also applies. "bundle_attach_rule" means a rule attached the profile to the session's Slack channel. "unspecified" is the third value, and more may be added over time. The field is set only when `issuance_path` is `broker_report`; other events, and events published before it existed, omit it.